**Q: We drive Claude Code programmatically, and a model change fails with `confirmation required, and this session cannot ask`. A colleague using `/model` in a `-p` run sees `(run /model interactively to confirm)`. What's going on?**

Both of you hit the same condition. A PreModelSwitch hook, which decides whether a model switch may proceed, answered `ask` and gave no reason. That answer calls for a confirmation prompt, and a control request has no means of displaying one, so Claude Code blocks the switch and keeps the current model. A `/model` command in a non-interactive `-p` run reports it with `(run /model interactively to confirm)` placed after the reason. Make the switch from an interactive session, or change the decision the hook returns for that model.